The `data` array returned by `GET /v1/organizations/usage_report/claude_code`, the beta Claude Code Usage Report endpoint of the Claude API, holds usage records for one UTC day. Every record has nine regular fields: `actor`, `core_metrics`, `customer_type`, `date`, `is_remote`, `model_breakdown`, `organization_id`, `terminal_type` and `tool_actions`. A tenth field, `subscription_type`, is optional. It takes the value `"enterprise"` or `"team"` for subscription customers and is `null` for API customers.